**Runbook: collecting a session's files on a Managed Agents poller host**

This runbook covers self-hosted Claude Managed Agents (beta on the Claude API and Claude Platform on AWS) with one sandbox per session, launched by a spawn script. The poller is the `ant` CLI process on the host that claims work items. The spawn script is what it calls to start a sandbox.

**How the deployment is assembled.** Three parts were set up, in this order:

1. A sandbox image that runs `ant beta:worker run` as its entrypoint.
2. `spawn.sh`, which hands the session details to a fresh sandbox.
3. The poller, started with `ant beta:worker poll --on-work ./spawn.sh`. Each work item that it claims produces one call to the script.

**Why files are collected from the host.** A sandbox takes its session details from environment variables at startup, handles that one session, and exits. The deliverables remain reachable afterward through a host directory mounted at `/workspace`. The image, built on your own base that must provide `/bin/bash`, declares that path in its last lines:

```dockerfile
WORKDIR /workspace
VOLUME /workspace
ENTRYPOINT ["ant", "beta:worker", "run"]
```

The script creates the directory and passes the mount to `docker run --rm`:

```bash
mkdir -p "/host/outputs/$ANTHROPIC_SESSION_ID"
# option on docker run:
#   -v "/host/outputs/$ANTHROPIC_SESSION_ID":/workspace
```

**Collecting.**

1. Find the parent directory in your `spawn.sh`. The path `/host/outputs` is an example, and you choose the real one.
2. After the sandbox exits, open the subdirectory named for the session ID.
3. Pick out the deliverables. The directory also contains the downloaded `skills/` tree and whatever intermediate files the session left.